Banner or token, not badge: that rule governs migration for three kinds of Claude Enterprise MCP tunnel page. It applies when the page in **Organization settings > Tunnels** displays "This is a beta tunnel", displays "Use connect tokens for this tunnel", or lists a **Beta token**. In those cases the banner or the token determines the path, and the **Beta** badge doesn't. The checks for upgrading from the research preview are read before the chosen path is followed.